# How to Set Up Claude for Financial Services Skills on an Enterprise Plan

Claude for Financial Services Skills are specialized tools in Claude for workflows such as valuation modeling, research reports and due diligence. Getting them in front of analysts takes action from both the organization's Owner and its members.

## Step 1: Request access

These Skills are a research preview, offered exclusively to Claude for Financial Services users who join the waitlist. Anthropic goes through the waitlist from time to time and grants access to interested users. As an Enterprise customer, contact your account manager to receive priority access.

## Step 2: Turn on two switches (Owner)

An Owner has to enable code execution and Skills for the organization:

1. Open Organization settings.
2. Search for "Skills".
3. Click the first result, where both switches appear.
4. Turn both on.

One switch is not enough. Until code execution and Skills are both on, members see no Skills.

The code execution switch is the organization-level control for the capability named "Create and edit files" (also called "Code execution and file creation"). Skills need it enabled, and they run in Claude's secure sandboxed computing environment. Enterprise members depend on their admin for this setting, whereas people with individual Free, Pro, Max or Ultra accounts manage it themselves in Settings.

## Step 3: Manage skills (each member)

After the organization has Skills enabled, a member opens their skills and adds or removes them as the work requires. Members can also upload skills of their own.